Medical training has three elements that Anthropic borrows for training engineers on Claude: learning from practicing physicians, working on real cases, and being assessed before practicing alone. Applied to engineers, these become learning from practitioners, practicing on realistic cases, and having one's work assessed before the credential is granted. Anthropic uses this medical model in the Frontier Deployed Engineer Residency within Claude Frontier Academy.